**Q: When does report-pack bring up putting my report on a schedule? And if I say no, will it keep nagging me?**

It won't. The report-pack skill in Anthropic's Small Business plugin tells Claude to offer the schedule one time, after a run the owner found useful. Offering earlier is ruled out because a cadence offered on a pack nobody has seen yet is "a subscription pitch." The question is asked plainly, for example "Want this every Monday morning?" On a yes, the cadence is saved with the report definition in the `report-builder` skill and confirmed in one line: "Saved. This runs every Monday morning." On a no, or on silence, the offer is dropped and never made again.